# Release Checklist: A New Task That Uses Claude's Thinking on Amazon Bedrock

This checklist applies before shipping a feature that relies on extended thinking, in which Claude reasons through a problem ahead of its final response.

**Know the default for your model.** Claude Opus 5 and Claude Sonnet 5 have adaptive thinking switched on by default. In that mode Claude determines the amount of reasoning for each request, and no token budget is set. Expect simple questions to often return fast and difficult ones to get more reasoning time.

**Read real reasoning.** Choose a few representative requests for the task and read their reasoning content. On Claude Opus 5 and Claude Sonnet 5, the text appears only when `display` is set to `summarized`.

**Re-run the evaluations.** Compare answers produced with thinking against answers produced without it. Each thinking token is billed, and the presence of reasoning text says nothing about whether the answer improved. The evaluation results decide whether the setting remains.

**Test normal reasoning content.** Confirm that the application handles a response containing readable reasoning along with the final text.

**Test redacted content.** When safety systems flag thinking, Claude returns an encrypted `redactedContent` field instead of readable reasoning. A special test string exists that forces this result, so the application's handling of it can be checked before release.

**Repeat for each new task.** The reading and evaluation steps apply every time thinking is enabled on a different task.